**Q: I want to bump our org-wide rate limits from Go. I assumed there's a `client.Beta.Organization.RateLimits.Update`, but I can't find it. Am I on the wrong type?**

You're on the right resource, but it has no `Update`. In the Anthropic Go SDK (anthropic-sdk-go), the beta organization-level `RateLimits` resource has exactly one method, `List`. It sends GET /v1/organizations/rate_limits, takes a context and an `anthropic.BetaOrganizationRateLimitListParams` value, and returns `*pagination.PageCursor[anthropic.BetaOrganizationRateLimit]` plus an error.

```go
// query is an anthropic.BetaOrganizationRateLimitListParams
limits, err := client.Beta.Organization.RateLimits.List(ctx, query)
```

The `Update` you may be thinking of lives on a different resource, `client.Beta.Organization.Workspaces.RateLimits`, which handles rate limits for a single workspace and offers both `Update` and `List`.